An operations director at a logistics firm needs a quick overview before a meeting: what ground does the company's card platform cover once it is connected to Claude? The platform is Pliant, which handles corporate cards and spend management, and its Claude marketplace listing names six key feature areas for the connector. Spending is for exploring transactions, account activity and trends. Receipts covers finding receipts and getting the receipt-inbox address. Transactions means commenting, categorizing, assigning and splitting. Accounting maintains suppliers, projects, categories and VAT rates. Cards includes requesting cards, changing limits, locking or unlocking, and approving requests. Members and teams covers inviting and updating members and organizing teams and budgets. All six operate within the user's existing Pliant permissions.